The owner of a landscaping firm wants last month fully wrapped up: books checked, forecast brought up to date and the results sent out. He types, "Close the books for me," and wonders which part of Anthropic's small-business plugin handles it.

A request to close the month or the books routes to the plugin's `/close-month` command. That command is a chain, and the month-end-prep skill is its first link. `/close-month` runs month-end-prep, which reconciles the accounting ledger against payment processor settlements and exports the close packet (an xlsx file plus a one-page PDF). Only after that does the command refresh the forecast and distribute the packet. Since the landscaper wants all three pieces of work, the command covers his request, and he has no need to call month-end-prep separately.